`AsAny()` is called twice on the way to the text of a Claude Message Batches API result in the Anthropic Go SDK. The first call, on `result.Result`, yields an `anthropic.MessageBatchSucceededResult` when the request succeeded. The second, on each block of `r.Message.Content`, is asserted to `anthropic.TextBlock`, whose `Text` field holds the response.

```go
switch r := result.Result.AsAny().(type) {
case anthropic.MessageBatchSucceededResult:
    for _, block := range r.Message.Content {
        if text, ok := block.AsAny().(anthropic.TextBlock); ok {
            fmt.Printf("[%s] %s\n", result.CustomID, text.Text)
        }
    }
}
```